Gabriel replays a list of terminal shortcuts through a headless setup script, including one that changes the look of the interface. The script gets back a one-line refusal and Claude never responds.

The Claude Agent SDK dispatches commands, prompts starting with `/<name>`, that work without an interactive terminal. `/theme` is a real built-in Claude Code command, but it needs an interactive terminal and isn't available in the session. For a built-in command in that position, the result is a fixed message, produced without a model turn:

```text
/theme isn't available in this environment.
```

Gabriel can drop such entries by comparing his list with `slash_commands` in the `system/init` message, where `/theme` and `/terminal-setup` don't appear.